The metric `claude_code_self_hosted_runner_info` carries a label named `client_label`, and by default its value is the hostname of the machine where the runner is running. That value is also what the runner, the process executing Claude Code cloud sessions on your hosts, sends at registration. From Claude Code v2.1.248 onward you can replace the hostname with a name of your own by setting `SELF_HOSTED_RUNNER_CLIENT_LABEL` or passing `--client-label <label>`. Runners are part of self-hosted environments, a public beta open to Team and Enterprise plans.